An organization that opted out of global routing in the past isn't bound to US-only Claude inference forever. If its data residency requirements have changed, it can let inference run in any available geography for better performance and availability. On the Claude Console's Data residency page (`platform.claude.com/data-controls/residency`), the workspace needs `"global"` added in the **Allowed** dropdown and selected in the **Default** dropdown. These menus correspond to `allowed_inference_geos` and `default_inference_geo`, which the migration had set to `["us"]` and `"us"`.